**Questions and answers about adding BrightHire to Claude**

*What is BrightHire for?*
Its stated purpose is to search, summarize and analyze hiring data. That wording comes from its listing in the Claude marketplace.

*Where is the listing, and can BrightHire be added to Claude?*
The address is claude.com/marketplace/plugins/brighthire. BrightHire can be added to Claude, and the listing shows an "Add to Claude" link for that.

*How many tools does the listing name?*
It names 11, in this order:

- `search`
- `get_scheduled_interviews`
- `get_interview_context`
- `get_interview_summary`
- `get_call_ai_notes`
- `get_transcripts`
- `get_candidate_summary`
- `get_scorecards`
- `get_job_description`
- `get_interview_guide`
- `get_coaching_report`

Ten of these names start with `get_`, and `search` is the exception.

*Does BrightHire reach data in an applicant tracking system?*
The listing says that it does. BrightHire can retrieve interviewer scorecards and candidate assessments from the user's ATS, the abbreviation that the listing uses for an applicant tracking system.

*Which ATS does the listing mention?*
Greenhouse is the one named. It appears as an example, in the phrase "interviewer scorecards and candidate assessments from your ATS (e.g., Greenhouse)", and no other system is listed alongside it.

*Is there a tool with scorecards in its name?*
There is one, `get_scorecards`, which is eighth in the list. The word "candidate" likewise occurs in a single tool name, `get_candidate_summary`.